Events that a Claude Managed Agents session produces before its event stream is opened do not arrive on that stream. A Python client that sends a `user.message` with `client.beta.sessions.events.send` and only afterwards calls `client.beta.sessions.events.stream` can therefore miss whatever happened in between. Reversing the order avoids the gap: connect to the stream, and send the message while it is live. This ordering is called stream-first.